A tunnel domain, such as `abc123.tunnel.anthropic.com`, is the domain that each MCP tunnel in Claude Enterprise has. The tunnel links a private Model Context Protocol (MCP) server to claude.ai, and each route name becomes a subdomain, giving connector URLs like `https://docs.abc123.tunnel.anthropic.com/mcp`. Only Claude can send requests to the tunnel domain. For that reason, test the tunnel from Claude; a browser or `curl` is not a valid way to check it.